**We signed someone out of Claude Enterprise and they logged straight back in. How do we actually keep them out?**

Signing out through the beta endpoint `POST /v1/organizations/users/{user_id}/sign_out` ends sessions but allows a fresh sign-in. Blocking access takes one of two other steps:

- Remove the member with the Admin API's `DELETE /v1/organizations/users/{user_id}`. If your identity provider manages membership, you can remove them only there.
- If your organization requires single sign-on, disable their account in your identity provider. New sign-ins stop, though the person stays in your member list.

Removal has a catch. When you remove someone but leave their identity provider account active, automatic provisioning can add them back to the Claude Enterprise organization the next time they sign in.